Most questions to Tomás's warehouse chatbot, which runs on the Claude API, finish after two requests. A few take three, and his logs show why: Claude asked for the stock count, waited for it, and only then asked for the delivery schedule.

This is sequential tool calling, and it is a known possibility. Current Claude models usually make parallel tool calls, several in one assistant turn, when a request clearly needs more than one tool; `claude-sonnet-5-5` did so in the Claude Cookbook's recorded weather-and-time run. On other prompts or models, though, Claude may send a single call and issue the second only after the first result comes back. Every such call adds a request/response round trip. Tomás's code should keep handling both patterns, and if the extra cycles matter, he can try the Cookbook's optional batch tool, which is designed to discourage this back and forth.